**Two work rhythms, two cache lifetimes**

Lena and Arjun both use Claude Code with an API key. Lena, a support engineer, leaves her session idle for half an hour between tickets. Arjun fixes bugs in short, unbroken bursts and then quits.

The prompt cache's time to live (TTL) is how long a gap the cached start of a request survives. With an API key, the main conversation defaults to five minutes. The one-hour TTL suits Lena, because on returning she skips the reprocessing that an expired prefix costs. It would cost Arjun more: he never idles past five minutes, so he would pay the higher cache write rate while the longer lifetime goes unused.

Lena sets `promptCacheTtl` to `1h`, or uses the `CLAUDE_CODE_PROMPT_CACHE_TTL` environment variable. Both require Claude Code v2.1.242 or later. Arjun keeps the default.